What is the least a game studio has to supply to compare two system prompts for its Claude-voiced tavern keeper? The narrative programmer has sixty player lines, a yes-or-no check for staying in character, and no patience for bookkeeping.

For a hillclimb eval report, the data file `state.json` (schema v2) has three required top-level fields:

```ts
metrics: Metric[],    // what each example is graded on
variants: Variant[],  // baseline first
examples: Example[],  // every row in the eval set
```

Her in-character check becomes one entry in `metrics`, for instance `{ "id": "in_character", "kind": "binary" }`. The original prompt goes first in `variants` with the id `"baseline"`, followed by the rewrite as `"v1"`. All sixty player lines belong in `examples`, since that array holds every row in the eval set, including the ones that went badly.